A marketer planning a drip campaign needs a starting shape before any copy is written. Eight such shapes exist, one each for educational drip, upgrade/upsell, event follow-up, product launch, win-back, re-engagement, lead nurture and onboarding. They are not fixed formats, since the number of emails and what they say are meant to change with the goal and the audience. These eight templates are part of the email-sequence skill in Anthropic's Marketing plugin, found in anthropics/knowledge-work-plugins.